The numbers look wrong to the developer of an antique-clock identification app: she allowed five lookups, counts three sets of results, and still gets a message that the limit was passed. Two other attempts in the same turn had failed.

Those failures explain it. The `max_uses` parameter on Claude's web search tool in the Messages API caps searches per turn, and failed searches count against the cap just like successful ones. Three good searches plus two failures use up `"max_uses": 5`.

What happens on the next attempt depends on how the search was called. For a direct call, the `web_search_tool_result` block is an error with the code `max_uses_exceeded`. For a call made from code execution, as in dynamic filtering on `web_search_20260209` and later, where Claude's code filters results first, the code execution run ends with an error.